Plugin shares in the Claude Plugins API are read-only. A share is a grant that extends a member-owned Plugin to the whole organization, to an RBAC Group, or to one member. `GET /v1/organizations/plugins/{plugin_id}/shares` reports these grants, and each one it lists was given by the Plugin's `owner`. Members give and withdraw shares in claude.ai, not through the API. The Plugins API is limited to Claude Enterprise organizations that do not have HIPAA readiness enabled.